**Q: I want our sales group to use Slack through Claude but not Jira. I looked under Capabilities in the role editor and saw nothing for either. Where is this on the Enterprise plan?**

Look at the Connectors tab, which sits next to the Capabilities and Permissions tabs in the role editor. Capabilities cover Claude's built-in features. Connector permissions cover the apps and services you've connected to your organization, such as Slack, Google Drive, or Jira. They control which connectors a custom role can use and also which tools on each connector. For your case, edit the sales group's custom role under Organization settings > Roles, allow Slack, and set Jira to "Blocked." This affects only members whose role is set to "Custom."